**Replacing a progress update with a block that holds both outputs**

A progress update is a later running result that an application sends for an async call on the Claude Messages API. If Claude's response to it was left out of `messages`, the update remains in the last `user` message. A new result for that call, running or final, then replaces the block with one that has both outputs and the new result's `status`. Dropping the old text would lose the update's output. Here two running outputs are merged:

```json
{ "type": "tool_result", "tool_use_id": "toolu_05", "status": "running", "content": "Shard 1 copied.\nShard 2 copied." }
```